If a customer says that the user profile for their internal use is already linked, the platform has no link to create for it. Otherwise, once the customer is ready, the platform generates an enrollment link for that profile. This step is part of onboarding someone who applies directly to Anthropic for Enterprise Frontier Safeguards (EFS) on Claude Platform, and it begins with sending the customer the instructions titled "Apply from a vendor's link".